`$.session.send` in a Claude Code mod resolves whether or not the message goes out. It gives `{ isDelivered: true }` once the message is queued, and `{ isDelivered: false, reason }` when nothing was delivered, so the mod has to check the result. This hook handles a `/ping` command, registered separately with `$.command.register`, by messaging the session whose id follows the command:

```javascript
on('command.run', { command: 'ping' }, async ($, e) => {
  const sent = await $.session.send({ to: { sessionId: e.args }, text: 'Status? One line.' })
  if (!sent.isDelivered) $.ui.toast('Not delivered: ' + sent.reason)
  return {}
})
```

Returning `{}` prints nothing in the transcript.